**How to Add Resource Reading to a Python MCP Client**

A resource in the Model Context Protocol (MCP) is server data, identified by a URI, that your application can insert into a prompt for Claude. These steps add a `read_resource` method to a Python MCP client class whose `self.session()` gives access to the MCP session.

Step 1: Add two imports. The `json` module parses JSON resources, and `AnyUrl` from pydantic wraps the URI string.

```python
import json
from pydantic import AnyUrl
```

Step 2: Request the resource and take the first item of the returned contents.

```python
async def read_resource(self, uri: str) -> Any:
    result = await self.session().read_resource(AnyUrl(uri))
    resource = result.contents[0]
```

Step 3: Continue the method body with the parsing logic. For text resource contents, the MIME type (the label that describes the content's format) decides what is returned.

```python
    if isinstance(resource, types.TextResourceContents):
        if resource.mimeType == "application/json":
            return json.loads(resource.text)

        return resource.text
```

With this logic, a resource marked `application/json` comes back as parsed data, and any other text resource comes back as the string in `resource.text`.

Step 4: Test the method in the running application. In the Claude Academy example application, type "@" followed by a resource name. An autocomplete list of the available resources should appear. Choosing an entry includes that resource's contents directly in your prompt.